**Choosing a Claude Opus 5.5 setup when each coding attempt has a target price**

Suppose a team on Claude Managed Agents has a price in mind for each coding attempt. Anthropic's 134-task internal benchmark (October 21 to 23, 2026; token costs only, session runtime excluded) offers reference points.

**If pass rate matters most,** Claude Opus 5.5 alone at its default `medium` effort scored highest: 72.1% at $4.78 USD an attempt, or $6.63 USD per passed attempt.

**If the target is under $2 USD,** Claude Opus 5.5 alone at `low` passed 63.0% at $1.84 USD, or $2.92 USD per pass.

**If the target is a little over $3 USD,** there are two routes.

- *Subagents.* Claude Opus 5.5 at `medium` delegates to Claude Haiku 5.5 at `medium`. That passed 68.8% at $3.35 USD ($4.86 USD per pass) with no added prompt, and 67.9% at $3.27 USD ($4.81 USD per pass) with a 113-word delegation prompt.
- *Mixed effort.* Send a share of tasks to `low` and the rest to `medium`. Anthropic calculated this route as a straight line between the two solo results and did not run it.

At $3.27 USD that line gives roughly 67.4%, so the prompted configuration was 0.5 points higher (interval 2.3 fewer to 3.2 more). The unprompted one was 1.1 higher at its own cost (1.2 fewer to 3.3 more). Subagents showed no clear gain over mixing effort levels.

One qualification favors subagents. Attempts that the evaluation voided counted as failures and hit only subagent configurations, 72 of 2,010 with the prompt. With voided and safety-stopped attempts removed from both sides, the prompted setup trailed solo `medium` by 1.7 points (4.4 fewer to 1.1 more) instead of 4.2. Some of the loss remains after that adjustment.